**The `command` field and the path to `uv`**

In `claude_desktop_config.json`, the `command` field of a Model Context Protocol (MCP) server entry names the program that Claude for Desktop runs to launch the server. For a Python server started with `uv`, the short value `"uv"` may not be enough, and the field may need the full path to the `uv` executable. Print that path with the first command on macOS or Linux, or the second on Windows:

```bash
which uv
```

```powershell
where.exe uv
```